Claude Code and Claude Cowork, when they run locally on a member's own computer, can now be covered under Anthropic's business associate agreement (BAA). Anthropic announced this for HIPAA-ready Claude Enterprise plans, and the coverage does not depend on zero data retention. It is not switched on by default: an organization obtains it on request. The account type it applies to is Enterprise.